**Our power users need a different setup from everyone else. How do people usually split that up on a Claude Desktop bootstrap server?**

Most teams keep one configuration profile per directory group or app role. A bootstrap server is the HTTPS endpoint you host that authenticates each Claude Desktop user and returns that user's configuration as JSON, so it can pick the profile from a claim in the token.

With Microsoft Entra ID, define an app role on the app registration, for example `cowork-power-user`. Assign that role to a group under **Enterprise applications → Users and groups**, then have the server read the token's `roles` claim to choose the profile. With Okta, put a `groups` claim on your custom authorization server and match on `payload.groups`.